A developer on a mobile banking app has tests that pass on Monday and fail on Tuesday. He wants several agents to inspect the codebase, and he wonders how to point them at the right project.

Claude Platform's orchestration mode example fits this job. It is a single-file agent on the Claude API that scouts a task and then splits it among parallel subagents. You aim it by launching it from the directory where the agents should work, which for a code review means the repository root. From there, the Python version is started with the task as its argument:

```bash
python orchestration_mode.py "Review this repository for flaky tests and propose fixes."
```

The example's bash tool runs model-written commands on the machine with no sandbox, so he should launch it only in a directory and environment that he is comfortable exposing.